Claude Skills for file generation (Excel, PowerPoint and PDF) work from the data placed in the prompt, and the form of that data affects token usage. The Claude Cookbook notebook "Claude Skills for financial applications" (October 15, 2025, model `claude-sonnet-5-5`) lists this among its performance tips: structured data, meaning JSON or CSV, is more efficient than prose.